A developer of a gym-membership system wrote "please do not browse the internet" into the system prompt of a Claude agent that only reformats class rosters. Claude Managed Agents has a direct setting for this. The agent toolset includes two web tools, `web_fetch` and `web_search`, and each can be switched off in the toolset's `configs` array, which holds per-tool settings. With the PHP SDK:

```php
use Anthropic\Beta\Agents\BetaManagedAgentsAgentToolset20260401Params;
use Anthropic\Beta\Agents\BetaManagedAgentsWebFetchToolConfigParams;
use Anthropic\Beta\Agents\BetaManagedAgentsWebSearchToolConfigParams;

$agent = $client->beta->agents->create(
    name: 'Roster Formatter',
    model: 'claude-opus-5-6',
    system: 'You reformat class rosters.',
    tools: [
        BetaManagedAgentsAgentToolset20260401Params::with(
            configs: [
                BetaManagedAgentsWebFetchToolConfigParams::with(enabled: false),
                BetaManagedAgentsWebSearchToolConfigParams::with(enabled: false),
            ],
        ),
    ],
);
```

Each tool has its own config class, so turning off both takes two entries. They should be enabled only when the job as described needs the web, which roster formatting does not. The code requires PHP SDK 1.0.0+; earlier versions need a `type:` argument on most `::with()` calls.